Only 25 good visitor questions exist so far for testing a maritime museum's Claude-powered exhibit guide, and collecting more means weeks of waiting for school groups. The developer plans to improve the prompt over many rounds, which is known as hill-climbing, and worries that the small set rules this out.

For an eval used this way, two routes reach the same resolution, meaning the smallest score change that the eval can detect. One is fifty-plus inputs with a random held-out slice, a randomly chosen portion set aside from the rest. The other is fewer inputs with more repetitions per input.

Both work because a pass-rate's noise floor is about `1/sqrt(n·reps)`, with `n` cases and `reps` repetitions. Fifty questions × 2 reps and 25 questions × 4 reps each give roughly ±10 points. The museum can take the second route, choosing the repetition count before the first paid round.